Methods whose names end in `Streaming` are how the Anthropic C# SDK exposes streamed Claude API responses, `client.Messages.CreateStreaming` being one example. The naming rule has no exception: a streaming method keeps the suffix even when no non-streaming version of it exists. Such methods return `IAsyncEnumerable` and generally map to responses sent as SSE (server-sent events) or as JSONL.